**`cma-server-keys` in self-hosted Claude Managed Agents: contents, and how is each value generated?**

It's a Secret in the `cma-server` namespace with two values. `CMA_SERVER__API_KEY` comes from `openssl rand -hex 32`. `CMA_STORE__CREDENTIALS_ENCRYPTION_KEY` comes from `openssl rand -base64 32`, so the two use different encodings.

```bash
ENCRYPTION_KEY=$(openssl rand -base64 32)
kubectl -n cma-server create secret generic cma-server-keys --from-env-file=/dev/stdin <<EOF
CMA_SERVER__API_KEY=$(openssl rand -hex 32)
CMA_STORE__CREDENTIALS_ENCRYPTION_KEY=$ENCRYPTION_KEY
EOF
echo "$ENCRYPTION_KEY"
```

The last line prints the encryption key, and you should keep a copy outside the Kubernetes cluster. The server uses this key to encrypt the credentials that it stores, and a restored database needs it.